**Fable pricing is beyond my side-project budget. What cheaper current Claude models keep the million-token window?**

Claude Opus 5.6, Claude Sonnet 5.6 and Claude Haiku 5.5 all do. Each has a 1M-token context window, a 128K-token maximum output and a default effort of `medium` on the Claude API. They differ as follows, with prices given as input / output per million tokens:

| Model | Price | Thinking | Knowledge cutoff |
| :---- | :---- | :---- | :---- |
| Claude Opus 5.6 | $4 / $20 | Adaptive (always on) | October 2026 |
| Claude Sonnet 5.6 | $2 / $10 | Adaptive (always on) | October 2026 |
| Claude Haiku 5.5 | From $0.10 / $0.50 | Adaptive | June 2026 |

Adaptive thinking lets the model decide how much to think, steered by effort. The Claude Haiku 5.5 figures are starting prices.